On-call engineer Amara notices that Anthropic has stopped checking her company's identity provider for fresh signing keys. Nobody on her team switched the checks off, and she wants them running again.

In the Claude API, the system automatically pauses JWKS (signing key) polling for a federation issuer, the record of a trusted external OIDC provider. To resume it, she calls the Update Federation Issuer endpoint, `POST /v1/organizations/federation_issuers/{federation_issuer_id}`, with an OAuth access token that has the `org:admin` scope and this body:

```json
{"jwks_polling_disabled": false}
```

The `jwks_polling_disabled` parameter works in one direction. Only `false` is accepted, and it re-enables polling after the system has paused it. Sending `true` is rejected, so Amara cannot use the parameter to pause polling herself.